**I want an alert whenever Inference hooks enforcement shuts itself off. What event should I watch for?**

Watch the Activity Feed for `inference_hooks_circuit_breaker_tripped`. In Inference hooks, available only to Claude Enterprise organizations, sustained failures of your AI security server (the HTTPS service that returns allow or deny verdicts) trip a circuit breaker that stops enforcement, and each trip is recorded as exactly one activity of that type.

Don't wait for follow-up entries to confirm it. While the breaker is tripped, no per-request Inference hooks activities are recorded, so that single trip activity is the feed's only record of the tripped window.